**How can I tell "the API returned an error" from "nothing came back"?**

*Both show up as `APIError` in my logs. Using the Anthropic TypeScript SDK.*

Look at two properties on the error. When the Claude API did respond, `status` holds the HTTP status and `headers` holds the response headers. With no response at all, as when the connection fails, both are `undefined`.

```typescript
function logClaudeError(err: unknown) {
  if (err instanceof Anthropic.APIError) {
    if (err.status === undefined) {
      console.log("No response received");
    } else {
      console.log(err.status, err.headers?.get("retry-after"));
    }
  }
}
```

The optional chaining in `err.headers?.get("retry-after")` keeps the lookup safe wherever `headers` might be missing.